**Required and additional fields on CreateDeployment**

CreateDeployment (`client.beta.deployments.create` in Python and TypeScript) sets up a deployment, an object that fires sessions in the Claude Managed Agents beta. It requires `agent`, which accepts the same shapes as on CreateSession, and `environment_id`. The body also takes `name`, `async_tools`, `initial_events` and `schedule`.

```json
{
  "name": "Weekly dependency review",
  "agent": "agent_abc123",
  "environment_id": "env_abc123",
  "async_tools": { "type": "enabled" },
  "initial_events": [
    { "type": "user.message", "content": [{ "type": "text", "text": "Review the dependencies." }] }
  ],
  "schedule": { "type": "cron", "expression": "0 20 * * 5", "timezone": "America/New_York" }
}
```